**A teammate cloned the repository and still gets prompts and no plugins**

After cloning a project, a teammate may find that Claude Code enforces the team's `deny` and `ask` rules straight away while still prompting for tools that the team allowed. Plugins from the team's declared marketplace may be missing as well. The reason is folder trust, which each person grants individually. Until it's granted, four things in the committed `.claude/settings.json` stay inactive: most `env` values, `extraKnownMarketplaces`, `permissions.additionalDirectories`, and the rules under `permissions.allow`.